Saved checkpoints are tied to individual logs. In the Access Transparency transparency log (beta, read through the Compliance API), a checkpoint is a short signed statement that commits to all entries so far through a Merkle tree hash, and a saved one is the starting point for later append-only proofs. Every child organization has its own log, so a checkpoint saved for one child says nothing about another child's entries. A parent organization verifying several children keeps one saved checkpoint per child and does not reuse one across them.